# Design note: an extraction pipeline and a chat assistant on Claude Opus 4.8

Our product has two components on Claude Opus 4.8. One extracts structured fields from order emails, and the other chats with customers about those orders. The model's defaults serve the two differently.

**Extraction.** Claude Opus 4.8 interprets instructions literally, which gives precision and reduces thrash. Structured extraction, carefully tuned API prompts, and pipelines that need predictable behavior are the cases where it generally performs better. Our part is to state everything we want, because the model does not infer unstated requests. If a rule should cover every order line in an email, the prompt says so explicitly.

**Chat.** The default prose of Claude Opus 4.8 tends to be direct and opinionated. It uses emoji sparingly and includes little validation-forward phrasing, meaning language that affirms the user ahead of the substance. Our assistant relies on a specific voice, so its style prompt needs a fresh evaluation against this baseline. That voice is warmer and more conversational than the default, so the chat prompt gains this instruction:

```text
Use a warm, collaborative tone. Acknowledge the user's framing before answering.
```

**Decision.** Each component keeps its own prompt. The extraction prompt lists fields and the scope of each rule, and the chat prompt carries the tone instruction shown above.